**Where does the `between_tools` thinking type go when the request has fallbacks?**

On the request's top-level `thinking`. With server-side fallback (beta header `server-side-fallback-2026-07-01`), an entry in `fallbacks` may have its own `thinking`, but that type is off limits there. An entry like this one fails:

```json
{"model": "<permitted fallback model ID>", "thinking": {"type": "between_tools"}}
```

The API returns a 400 `invalid_request_error`:

```text
fallbacks.{index}.thinking: `thinking.type` "between_tools" cannot be set on a fallback entry; set it on the top-level `thinking` instead
```

You can fix it in either of two ways. Move `between_tools` up to the request, or give the entry a different thinking type.